`invention-intake`, the first-pass invention screen in Anthropic's ip-legal plugin (repository anthropics/claude-for-legal), weighs its two possible errors unequally. It calls under-flagging an invention that should have been filed a "one-way door": the one-year US bar runs, foreign rights are lost at first public disclosure, and a competitor may file first. Over-flagging, by the skill's account, costs only a prior-art search that comes back empty. Its instruction is "Stay on the two-way door side."